At a regional retailer, the person who looks after Slack sends two Claude setting changes for a whole workspace in one request, and one of them is rejected. Did the other go through? It did not. Update Slack Workspace, a Claude Tag endpoint in Anthropic's beta API, stores no setting from a request if any value in it is refused:

```
POST /v1/organizations/claude_tag/slack_workspaces/{id}
```

The administrator corrects the bad value and sends both changes again. There is no need to include the rest of the configuration, because the update is partial and a setting left out stays unchanged. To drop a value so that the workspace inherits it, the administrator sends that setting as null, which clears it.